Would summarizing the conversation partway through lower the bill? A freelance developer asks this about her manuscript-editing tool on the Claude API, which handles both short poems and full novels.

The feature is compaction, a server-side edit that summarizes the conversation and continues from the summary. Its payoff depends on session length. In Anthropic's measured runs, compaction took roughly a third off the bill on the long run and saved nothing on the short run. Those figures are directional, not guarantees, but they point to the novel sessions as the candidates and give no reason to expect savings on poems.

Summarizing is not free. The summarization call is billed like any other request, and it appears under `usage.iterations`. She should include those entries when comparing the cost of a finished novel edit with and without compaction.